**Tuning a legal summarization prompt without guessing**

*I keep rewording my Claude prompt for contract summaries and honestly can't tell if version 7 beats version 3. How do people do this properly?*

Some iteration is normal, since a prompt often needs testing and optimization before it's production ready. What's missing is a systematic process. Define your success criteria first, then build a strong empirical evaluation on them, meaning a repeatable test that scores the summaries each prompt produces. With that in place you can optimize the prompt against results.

Combine quantitative and qualitative methods. Candidates include ROUGE and BLEU scores (overlap with reference summaries), contextual embedding similarity (closeness in meaning), grading by an LLM such as Claude against a rubric, and review by legal experts. The same process tells you when the solution is ready for production.